Rafael tracks token consumption for a literature-review agent written with the TypeScript Agent SDK. The agent hands much of its reading to subagents, yet the totals he records barely move between a light run and one with heavy delegation.

He is reading `usage` on `SDKResultMessage`, the final result message. That field covers the main agent loop only and excludes subagent and auxiliary model calls. In streaming-input sessions it is also per-turn. For token and cost accounting, the preferred field is `modelUsage`, which gives per-model totals and includes subagents along with the main loop.

```typescript
function logTokens(result: SDKResultMessage) {
  console.log("main loop only:", result.usage);
  console.log("for accounting:", result.modelUsage);
}
```

When switching, Rafael must stop adding results together in streaming-input sessions, since `modelUsage` totals there are cumulative across turns and the latest result is the one to read.